Where did a particular group come from? An administrator reviewing Claude Enterprise groups with the Admin API, for instance through `GET /v1/organizations/rbac_groups`, can answer that from the group object. If the identity provider provisioned the group, the value is `scim`, and if someone created it in claude.ai, the value is `direct`. The field holding either value is `source_type`.